**Q: I've written MCP tools for a while. As far as I know, a tool can only give back text, images, resources or structured data. Has that changed?**

That list describes traditional Model Context Protocol (MCP) tools, whose output the host displays as part of the conversation. MCP Apps extend the pattern. With MCP Apps, a tool can declare, in its tool description, a reference to an interactive UI. The host, meaning the application that shows the conversation (Claude Desktop is one example), then renders that interface in place. A tool is therefore no longer limited to output that users read or view; it can bring along an interface they work with.